**A workspace called "Claude Code" showed up in our Claude Console and none of the admins made it. Where did it come from?**

Anthropic created it automatically. The first time a member of your organization signs in to Claude Code with their Claude Console account, a workspace named Claude Code is set up in the organization and that member is added to it. Each member who signs in to Claude Code afterward gets added in the same way, so its membership grows as more people start using the tool.

The workspace exists to keep Claude Code traffic apart from your other API workloads. Its appearance simply means someone in your organization has signed in to Claude Code with a Console account.